Refactoring may leave code with fewer lines and better quality, which makes line counts a potentially misleading measure of productivity. The Claude Code ROI guide by Kashyap Coimbatore Murali cites this as the reason for giving its lowest rating, low reliability, to one of its three core productivity metrics. That metric tracks code additions and modifications, and Claude Code telemetry names it `claude_code.lines_of_code.count`.